**Q: PageDown in Claude Code's fullscreen mode only moves half a screen. Shouldn't it be a full page?**

Half is the intended distance. In the `Scroll` keybinding context, available when fullscreen rendering is enabled, `scroll:pageUp` (PageUp) and `scroll:pageDown` (PageDown) scroll half the viewport height. `scroll:halfPageUp` and `scroll:halfPageDown` behave identically. They're unbound and are provided for vi-style rebinds.

Full-height scrolling comes from `scroll:fullPageUp` and `scroll:fullPageDown`, which also have no default keys. Bind them in `~/.claude/keybindings.json`, using example keys like these:

```json
{
  "bindings": [
    {
      "context": "Scroll",
      "bindings": {
        "meta+k": "scroll:fullPageUp",
        "meta+j": "scroll:fullPageDown"
      }
    }
  ]
}
```